**Q: Newbie question. I have a proposal PDF, a spreadsheet with our mutual action plan, and some notes in Word. How do I get them to Claude in Cowork for call prep, and where does the finished sheet go?**

Drag those files into one folder on your machine, then point Claude at that folder as the working folder in Cowork's chat bar. A folder such as `Accounts / Northwind / calls` might hold `mutual-action-plan.xlsx`, `call-notes-apr10.docx` and `proposal-v2.pdf`. Claude Cowork reads its inputs from that folder and writes the prep sheet back into the same folder, so the output ends up next to the deal documents it was built from.